**`usage` and `usage.iterations` compared**

`usage` and `usage.iterations` differ in scope after the Claude SDK automatically resumes a turn with Resumable Messages (beta header `resumption-2026-10-08`). `usage` is the total of the turn. The exception is a turn that more than one model served: `usage` then covers the last of those models only, while `usage.iterations` covers them all.